Seeing **Failing** and an old error right after reviving a Claude API telemetry destination doesn't have to mean that the repair failed: the Console's **Delivery** column can keep that state until the next delivery. OpenTelemetry export itself restarts in about a minute. To get a disabled destination to that point, correct the underlying problem, set the **Workspace** filter on the OpenTelemetry settings page to **All**, and click the destination. Confirm the repair with **Send test**, and finish by clicking **Enable**.